**I run paid social for a few brands, and I'm wary of letting an assistant touch live budgets. If I use Meta Ads by Markifact in Claude, will it just go ahead and change bids on its own?**

Not according to Markifact's listing in the Claude marketplace, which states: "Every change waits for your approval." A bid or budget edit is therefore described as pending until you approve it. The same listing sets out what Markifact's Meta Ads MCP, the integration behind the plugin, can do. It builds Facebook and Instagram campaigns, ad sets and ads. It manages budgets, bids, audiences and creatives. It also pulls reports with breakdowns. Both the capabilities and the approval step are claims made in the plugin's listing.